**Q: Do I need to be an Owner to send out a survey in Claude? I lead our enablement team and I'm on a custom role.**

Owner status isn't required. Surveys are short in-product questionnaires, available in beta on Claude Enterprise plans, and four kinds of users can both create and view them: Primary Owners, Owners, Admins, and anyone whose custom role grants Analytics view access. In your case the deciding factor is whether your custom role includes that Analytics view permission. If it does, you can build surveys and read their results. Keep in mind that organizations using customer-managed encryption keys (CMEK) can't use surveys at all during the beta, whatever role a person holds.